At a travel company, the site reliability engineering (SRE) manager keeps services running, while a separate group builds AI features. She has watched teams adopt their own tools before, and each time her on-call staff ended up unable to see part of the system. She wants the AI group's work to stay visible without a new isolated tool. Datadog claims that Datadog Agent Observability meets this need: in its words, it lets organizations "keep AI systems reliable without adding another silo". The method is to bring AI builders into the same platform that SRE and DevOps teams already use. For her, if her team already works in Datadog, the AI group would join them there, and both groups would share one platform. The claim appears in the product's Claude Marketplace listing.